# Reference card: which page to open during Claude Tag's first week

Claude Tag, Claude's Slack teammate for Team and Enterprise plans, is rolled out in rings after the organization spend ceiling is set once. It starts in one pilot channel where the admin team works, moves to one team with real work and its own instructions, and finally reaches everyone who asks. The first week is for watching the pilot.

| Question | Where to look | Notes |
|---|---|---|
| Which channels is it in? | Channels tab under Claude's access | Lists each channel automatically, including those with no spend |
| What has each channel spent, and what is its limit? | Usage page | Promotional-credit usage shows as $0.00 |
| What is the spend with promotional credits included? | Analytics page | Spend by channel, read-only |
| What is scheduled? | Activity page, under Claude Tag in Organization settings | Opens for Owners, not the built-in Admin role |
| Which network calls did it make? | Activity page | Hourly export of calls made through Agent Proxy |
| What has it been working on? | Ask Claude Tag in the channel | |

Memory, the notes Claude Tag records as it works, can be reviewed in three ways. The Activity page gives the organization-wide view of memory files. The ⋯ menu on a workspace's or channel's page lets an Owner read, edit or delete them. Inside a channel, any member can ask Claude Tag what it remembers and have it update or forget an entry.

Once the spend check, the schedule check and the conversation with Claude Tag turn up nothing of interest, stop watching and open ring two. Until then, stay with the pilot channel.